A private equity target may be unknown to the firm, already in correspondence with it, or one the firm passed on before. Three labels record these cases: "New" for no prior contact, "Existing" for prior correspondence (with a summary of it), and "Previously Passed" for evidence of an earlier pass. They are the output of the CRM Check step in Anthropic's deal-sourcing skill, from the anthropics/financial-services repository, whose example flow drafts emails for the "New" companies.